The weekly access spreadsheet at a ski resort claims that all staff can use a lift operator's homemade snow-report plugin, yet nobody but the operator can. The developer built the sheet from this Claude Enterprise Plugins API call:

```
GET /v1/organizations/plugins/{plugin_id}/shares
```

Shares decide who can use a member-owned plugin. The owner creates them in claude.ai and can share with every member, with a group, or with named members. A listed share is not proof of access, however. If the organization has turned off that kind of sharing in its claude.ai settings, the share still appears in the list but gives no one access while the setting is off, and the list does not show whether it is.

The developer should label the column "shared with" and compare each kind of share with the organization's sharing settings in claude.ai. The API cannot change shares.